A contractor, Dele, is about to point a code-reviewing helper at a client's projects. Some are tidy, one is an old tangle with hundreds of flaws, and parts of it are hard to interpret. He wants to say in advance what the helper should do in each case.

The analysis agent template in `system-prompt-design.md`, found in Anthropic's plugin-dev toolkit for Claude Code plugins, addresses all three under its Edge Cases heading:

```markdown
**Edge Cases:**
- No issues found: Provide positive feedback and validation
- Too many issues: Group and prioritize top 10
- Unclear code: Request clarification rather than guessing
```

For the tidy projects, the agent is told to give positive feedback and validation. For the tangled one, it is told to group the issues and prioritize the top 10. Where code is unclear, the instruction is to ask for clarification and not to guess.